**Operator notes for a Managed Agents workflow dashboard**

These notes are for a dashboard that tracks workflow runs in Claude Managed Agents (beta, header `managed-agents-2026-04-01`). A workflow is an agent-written program that runs many agents in session threads, a run is one execution of it, and a run's work is organized in phases.

**Label columns.** Text may arrive shorter than the agent wrote it. For both runs and phases, `name` is trimmed by the server to 64 characters and `description` to 256.

**Panels we cannot build.** The client has no view of the workflow's code, of the agent's tool calls for starting and managing runs, or of what each thread returns to the workflow. An operator who needs the workflow can ask the agent for it.

**Buttons we cannot offer.** A direct "end run" event does not exist, although archiving the session can end runs. A per-thread stop by ID is unavailable for a run's threads, and archiving such a thread is blocked while the run is open.

**Handling `workflow_run.error`.** The event can mean different things depending on timing, because the server has limits and rules for workflows beyond the listed ones:

- Over an unlisted limit at start: the start is refused, so the dashboard has no run to show.
- Over an unlisted limit later: the run can go on to end with `unknown_error`.
- A broken rule that is not a limit, found after the start: the run can go on to end with `program_error`.